Cache diagnostics runs a store, rebuild and compare sequence on the Claude API to locate the cause of a prompt cache miss.

1. For a request that includes the `diagnostics` object, the API stores a lightweight fingerprint keyed by the response `id`.
2. When the next request names that `id` in `diagnostics.previous_message_id`, the API rebuilds a fingerprint for the new request.
3. The API compares the new fingerprint with the stored one.

The response then carries a `diagnostics` object describing the first point of divergence between the two requests.